**Who writes `trajectory/scores.tsv`?**

*Does my eval runner have to emit `trajectory/scores.tsv` for the hillclimb loop, and what's supposed to be in it?*

The report builder derives it, in both its full and lite forms, so it is not a file for your runner to write. It lives at `.claude/hillclimb/<flow>/trajectory/scores.tsv` in the default working directory of the `/claude-api hillclimb` loop, which improves a Claude-powered app against a fixed eval over several rounds. The file holds the per-case mean of the primary metric, with one column per round. Reading across the columns for a case shows how that case's score moved from round to round.